**Fund the billing account** is one of the tenant-level checks on the Readiness page in the Claude for Government tenant admin portal. It shows as unfinished when no billing account linked to an active organization has a positive balance. A tenant administrator does not clear it on a settings page; the funding is arranged with Anthropic.